Before approving an Agent Skill for deployment, an enterprise reviewer needs to know which findings weigh most. Hardcoded credentials, network access patterns, MCP server references, instruction manipulation and code execution all carry High concern. Tool calls and filesystem access scope rank lower, at Medium. Those five High and two Medium indicators, seven in total, form the risk tier assessment.